In the "Since We Last Met" recap of the `estate-and-tax-brief` skill, from Anthropic's Claude for Financial Advisors plugin, each action item gets its own status on its own line: done, not done, or "no update since it was logged." Claude is told to take that status from the CRM record itself. An item the record doesn't show as acted on cannot be marked "done" by inference from a later note, and the recap may not describe a meeting the CRM doesn't record. A single closing line saying no updates are available does not meet the rule.